**Is the Security posture data from the Compliance API a cached report?**

*I assumed the Security posture results came from some nightly scan. How stale is the data I get back?*

The results are not a stored report from an earlier run. The Compliance API's Security posture results endpoint evaluates an organization's security controls at the time of your request. The top-level `evaluated_at` field holds the moment at which every control in that response was evaluated, as an RFC 3339 timestamp in UTC:

```json
"evaluated_at": "2027-02-09T09:00:02.417305Z"
```

One timestamp covers the whole `controls` array. Keep the scope in mind too: the response has an entry for most of the organization's security controls, so don't treat it as a guaranteed list of all of them.